**`ANTHROPIC_IDENTITY_TOKEN_FILE` and the `ant` CLI**

`ANTHROPIC_IDENTITY_TOKEN_FILE` names the file from which the `ant` CLI takes its identity token for Workload Identity Federation with the Claude API. The CLI reads the file again for every token exchange. When Okta is the identity provider and a shell stays open for a long time, write a newly fetched Okta token into the file on a timer so that later exchanges pick it up.